**Who in the organization can delete an attestation's comment by clearing?**

Every member allowed to attest on claude.ai's Security posture page is also able to clear an attestation, and with it the comment, which cannot be restored. A confirmation prompt comes before the deletion. To reach the action, open the control's details and look at the end of the attestation's line for the actions menu holding **Clear attestation**. On certain attestations, such as one that has ended on an automatic or information-only control, a trash-icon button replaces the menu.